The human credential is one end of the agentic identity spectrum in Anthropic Deputy CISO Jason Clinton's CISO guide to agentic AI, opposite the system service account. It applies when an employee uses a chat interface or a personal agent harness like Claude Cowork on their laptop. In that case the person at the keyboard is accountable for the outcome, the same way they are accountable for anything else done with their credentials.